**Q: Duplicate rows per ID. Want only the latest. SQL?**

Number the rows within each key and keep row one. The deduplication pattern in the `sql-queries` skill of Anthropic's data plugin builds a CTE (a named query in a `WITH` clause) called `ranked`. Inside it, `ROW_NUMBER()` is partitioned by `entity_id` and ordered by `updated_at` descending, under the alias `rn`, so the most recent record for each key gets number 1. The final statement then filters with `WHERE rn = 1`.

```sql
-- Keep the most recent record per key
WITH ranked AS (
    SELECT
        *,
        ROW_NUMBER() OVER (
            PARTITION BY entity_id
            ORDER BY updated_at DESC
        ) as rn
    FROM source_table
)
SELECT * FROM ranked WHERE rn = 1;
```